**We use Claude through Google Cloud, the Anthropic managed setup. Is the Messages usage report still at api.anthropic.com for us?**

Google Cloud (Anthropic managed) has its own address for Get Messages Usage Report, on the `claude.googleapis.com` host:

```
https://claude.googleapis.com/v1/projects/$ANTHROPIC_GOOGLE_CLOUD_PROJECT/locations/global/claudeOrganization/invoke/v1/organizations/usage_report/messages
```

The URL path carries your Google Cloud project, shown here as the `ANTHROPIC_GOOGLE_CLOUD_PROJECT` environment variable, and the location `global`. After `claudeOrganization/invoke` comes the same path that the Claude API uses, `/v1/organizations/usage_report/messages`. The request is a GET that reports Messages API usage in time buckets. Keep in mind that the endpoint is part of the legacy Usage and Cost API, and that new integrations should use `GET /v1/organizations/analytics/usage` in the Usage and Cost Analytics API.